**An expected customer does not turn up**

If a question about an account comes back without the customer everyone knows is in the CRM, look at the channel's CRM connection, since access is limited to what the admin's connected login can see. Start by asking "@Claude what can you access from this channel?" and follow that with a request to the admin to check the connection. These are the steps for a missing record in Claude Tag.